Does reading agent conversations call for yet another credential? A backend developer at a ferry operator on Claude Enterprise asks this while planning a page that lists employees' Cowork and Claude Code sessions and opens each transcript. The team already holds two Compliance API credentials: an Admin API key and a Compliance Access Key.

No new kind of key is needed. Session transcript retrieval in the Compliance API works with an existing Compliance Access Key, provided the key carries the relevant scope. That key type is also mandatory: listing the sessions users run in Claude apps and agents, and fetching their transcripts, both require it. The Admin API key can query the Activity Feed but cannot do this job.

She sends requests to `https://api.anthropic.com`, passes the Compliance Access Key in the `x-api-key` header, and sets `anthropic-version` to an available version such as `2026-10-21`.